To see Anthropic's review notices to the organizations within an API key's reach, with the most recent at the top by default, a caller needs a key that can read the cases involved. A notice is left out of the results if even one case in its `case_ids` is unreadable to that key. The beta Compliance API endpoint that produces this list is List Review Notices:

```
GET /v1/compliance/review/notices
```